*Our plan was to store only the `anthropic-thinking-prefix-mismatch` response header for Claude Opus 5.5 traffic. Anything wrong with that?*

Yes. Anthropic has not published that header, it may change or stop without notice, and streamed responses can miss it. Log it when present, but add two more things to each Claude API request record.

First, keep every `input_transformations` entry, the response-body list of thinking blocks that were dropped or failed the preserved-thinking check. The field appears only when the request carries the header that enables it.

Second, compute client-side hashes of the three parts a thinking block is bound to: the canonical `system`, the name-keyed `tools`, and the `messages` up to each replayed thinking block. Comparing hashes across turns locates the request where bound content changed, even without the mismatch header.